On Friday afternoon, a campground booking developer finishes connecting a cancellation-handling agent to the reservations MCP server. He wants proof that it works before the weekend rush.

The agent uses a workload authorization grant (Claude Managed Agents, beta, by request), which lets it authenticate as itself through a `wag` credential in a vault. Creating that credential doesn't contact the server, so a successful create response says nothing about whether the server will accept the agent. The test is a real session:

1. Start a session that references the vault.
2. Send a message that requires one of the server's tools, such as asking for tomorrow's cancellations.
3. Confirm the tool call if it requires approval.
4. Look in the session's events for `agent.mcp_tool_result` with the tool's output.

An event carrying the output shows that the setup works. An error in its place means the call failed.